Car, electric car and two-wheeler insurance are the products Acme Insurance lists in Anthropic's sample support chatbot for the Claude API. To keep conversations within that catalog, the Python prompt includes two written instructions: "Only provide information about insurance types listed in our offerings." and "If asked about an insurance type we don't offer, politely state that we don't provide that service." A question about commercial insurance, which is not on the list, would call for the polite decline. Both instructions sit at the top of the numbered list in the `ADDITIONAL_GUARDRAILS` constant.